Tool search appends tool schemas; it does not swap them. That detail makes it the cache-safe method of dynamic tool discovery for agents on the Claude API. Prompt caching relies on a matching prefix, and adding or removing tools mid-session invalidates the cache. Because tool search leaves the existing prefix in place as Claude loads further schemas, the cache is preserved.